A product manager has finished installing a finance chat demo. She wants to know where to open it, what to type first, and how to look behind a conversation.

The copilot-kit-ag-ui finance assistant quickstart in anthropics/claude-quickstarts starts with `npm run dev`, and the chat opens at http://localhost:5173. The project's `CLAUDE.md` tells Claude Code, when it guides setup, to suggest a first prompt at this point, for example: "If I invest $500/month at a 7% annual return, what will I have in 20 years?"

The same file tells Claude Code to point out the Console trace URL. The server logs one such URL for each session, a session being the Managed Agents conversation whose state is kept server-side. She finds the URL in the server's log output.